**Timeline: a system message moving through a Claude API conversation (TypeScript)**

A chat widget offers a button for shorter answers. This is a mode switch, one of the two typical uses of a mid-conversation system message in the Claude API, the other being injected state. Such a message is a `{role: "system", ...}` entry inside `messages`, separate from the top-level `system` parameter of `client.messages.create`.

**Request 1.** The array holds one user message. The system prompt goes in top-level `system`, because a system entry can never be `messages[0]`.

**Request 4.** The button has been pressed and the visitor sends a new question. The entry goes directly after that question, at the end:

```typescript
const response = await client.messages.create({
  model: MODEL_ID, // must support mid-conversation system messages
  max_tokens: 16000,
  system: STABLE_SYSTEM,
  messages: [
    ...history,
    { role: "user", content: userMessage },
    { role: "system", content: "Terse mode enabled - keep responses under 40 words." },
  ],
});
```

If `MODEL_ID` names a model that lacks the feature, the API returns a 400.

**Request 5.** The order now runs user, system, assistant, user. The entry is no longer last, yet it remains valid because an `assistant` turn comes right after it. Dropping that reply would leave a user message directly behind the system entry, which breaks the rule that the entry is either final or followed by an `assistant` turn.

**A tempting shortcut.** The widget might append the entry the moment the button is clicked, straight after Claude's last plain reply. That position is not permitted. An `assistant` message can precede the system entry only when it ends in server-tool use. In every other case a user message must come immediately before it.